**Wrong spreadsheet attached to a project**

*Someone added the wrong spreadsheet to a project whose ID starts with `chan_`. How do I get rid of only that file with the Compliance API, and can I get it back later?*

If `is_coordinated` is `true`, the project is in the new projects experience, and Delete file removes one of its attachments when given the file's current ID. Every save assigns a new ID, so call List project attachments right before deleting. You can't get the file back: after success the API stops returning the attachment, and the stored content is then erased. Export it first if you must keep it.

Some content can remain. A file that a user attached to a message may survive as the original upload. The endpoint is for Claude Enterprise and needs `delete:compliance_user_data`.